# Design Note: Append-Only Sessions Under the Preserved-Thinking Check

**Background.** Some Claude models run a preserved-thinking check on Claude API requests, binding each thinking block to the conversation that produced it. Which models are checked changes with releases and is listed on the Preserved thinking documentation page. On those models, editing `system`, `tools` or earlier messages invalidates prior reasoning, and the same edits restart the prompt cache.

**Decision.** `system` and `tools` stay fixed for a session, and `messages` only grows. This one rule protects both reasoning and cache.

**Making changes within the rule.** Most edits have an append-only equivalent, subject to model availability. New instructions go in a mid-conversation system message, which is a `role: "system"` entry in `messages`. Tool changes use `tool_addition` or `tool_removal` blocks. Temporary text goes in a turn-scoped reminder with `clear_at`.

**Fields the check ignores.** `cache_control` markers, `effort`, `max_tokens` and `tool_choice` can vary without failing it. The cache has separate rules, and changing top-level `effort` should still be counted as a restart.

**Deployments.** A release that moves content out of `system` or `tools` edits every live conversation. The harness therefore stores each session's bytes for those fields and keeps sending them, reserving the new bytes for new sessions. A harness that cannot do this gives in-flight sessions one cold miss and, where the check is enforced, rejections until their thinking blocks are dropped.

**Failure handling.** Rejection is the default for an invalid edit where enforcement applies. Opting in to dropping the failing blocks requires a beta header, which the response's list of dropped blocks also needs. Dropped blocks are not billed, though the model may think again to rebuild them and raise session cost.